`error.type` identifies why a chat call such as `chatClient.sendToAll()` failed in the Zoom Video SDK for Web. The Zoom plugin's chat guide in anthropics/knowledge-work-plugins switches on three values: `IMPROPER_MEETING_STATE` (not in a session), `INSUFFICIENT_PRIVILEGES` (chat disabled or no permission) and `INVALID_PARAMETERS` (invalid message or receiver).

```javascript
try {
  await chatClient.sendToAll('Hello');
} catch (error) {
  switch (error.type) {
    case 'IMPROPER_MEETING_STATE':
      // Not in a session
      break;
    case 'INSUFFICIENT_PRIVILEGES':
      // Chat disabled or no permission
      break;
    case 'INVALID_PARAMETERS':
      // Invalid message or receiver
      break;
  }
}
```